**I scoped my telemetry destination policy to one workspace ARN on Claude Platform on AWS. Isn't that the least-privilege way to do it?**

Not for most of these actions. On Claude Platform on AWS, seven of the nine telemetry destination IAM actions are account-scoped, meaning they are not tied to a workspace resource. A workspace ARN on them has no effect, so the statement needs `Resource: "*"`.

The account-scoped ones all carry `Account` in their names: `CreateAccountTelemetryDestination`, `GetAccountTelemetryDestination`, `ListAccountTelemetryDestinations`, `UpdateAccountTelemetryDestination`, `DeleteAccountTelemetryDestination`, `TestAccountTelemetryDestination` and `ListAccountTelemetryDestinationWorkspaces`.

The two exceptions are `AddTelemetryDestinationWorkspace` and `RemoveTelemetryDestinationWorkspace`, which apply to the workspace named in the request route.